`claude-opus-5-6` and `claude-fable-5-2` are the two model choices recommended when drafting a Claude Managed Agents agent config, the reusable definition of tools, skills, model and system prompt. The first is the default pick. The second, Claude Fable 5.2, replaces it when the agent faces the hardest long-horizon work. A job outside that category stays on `claude-opus-5-6`.